The learner workbook is part of the AI Fluency for pK-12 Train the Trainer kit on Claude Academy. It is meant for the audience: the educator who runs the session hands it to the teachers who attend. In the kit it sits alongside a ready-to-run workshop deck and a facilitator guide, which is built into the deck as speaker notes.